**A `deployment_run.failed` webhook landed with no error text in it. Where does Managed Agents put the reason?**

On the deployment run. Claude Managed Agents webhook payloads hold only the event type and resource IDs, so take `data.deployment_run_id`, fetch that deployment run, and read `error.type` and `error.message`. The event means the scheduled run did not create a session, so there is no session to inspect.

Its counterpart follows the same pattern. `deployment_run.succeeded` means the scheduled run created its session. It reports session creation only and says nothing about the outcome of the agent's work. Fetch the deployment run for its `session_id`, then subscribe to the session events to follow what the agent does. Both events apply to scheduled runs only, since manual runs emit no `deployment_run.*` events.